Finding the name of a file, project document, or artifact from a Compliance API activity takes a separate lookup. Take the ID on the activity and query it with a Compliance Access Key that has the `read:compliance_user_data` scope. The extra step exists because the Activity Feed stopped returning names and titles on September 24, 2026, for older entries as well as new ones, leaving `filename` and `title` blank or absent.